Sixteen key-value pairs is the most that a Claude Managed Agents memory store (a container for agent memories) on Amazon Bedrock may carry once an update is applied. The count covers the result, so existing keys that the request leaves out are included in it. Values may run to 512 characters, and keys need between 1 and 64. These limits belong to the `metadata` field that the beta Update a Memory Store endpoint changes.